A freelance developer is about to start working in the programming environment that Salesforce itself makes. Before opening it, she wants to know whose AI model will handle coding if she changes nothing.

The environment is Agentforce Vibes, Salesforce's own development environment, and Claude is the default coding model inside it. Anthropic stated this in its Salesforce case study, originally published Oct 26 2026.

The case study lists this alongside a separate fact that is easy to confuse with it. Salesforce made Claude Code the primary AI agent across its engineering organization. Claude Code is one tool and Agentforce Vibes is another: the first is the agent Salesforce chose for its engineers, and the second is Salesforce's development environment, where Claude holds the default position for coding. For her question, the answer is Claude.